A Python developer who wants to call the Claude API needs two steps before creating a client: add the SDK to the environment, then import it. Both steps use the word `anthropic`. In the shell, the SDK is added by running `pip install anthropic`. At the top of the Python file, the matching line is `import anthropic`.

```bash
pip install anthropic
```

```python
import anthropic
```